`tools` and `prompts` are optional top-level fields in the v0.4 manifest of an MCPB bundle, the package format for a local stdio MCP server and its runtime. Each is a declarative list used for marketplace display, and neither is enforced at runtime. Two companion flags, `tools_generated` and `prompts_generated`, are set to `true` when the server's tools or prompts are dynamic and can't be listed statically.